# How to list an organization's verification activity with the Compliance API

To see what your organization applied for, whom it invited to a role and which accounts it linked, filter the activity feed by type.

## 1. Request the three types

Pass each one in `activity_types[]`. This parameter cannot be combined with `exclude_activity_types[]`.

```bash
curl -G https://api.anthropic.com/v1/compliance/activities \
    -H 'anthropic-version: 2026-10-21' \
    -H "Authorization: Bearer $ANTHROPIC_COMPLIANCE_API_KEY" \
    --data-urlencode 'activity_types[]=verification_program_application_created' \
    --data-urlencode 'activity_types[]=verification_program_role_invite_sent' \
    --data-urlencode 'activity_types[]=verification_portal_account_linked'
```

## 2. Read the applications

Each `verification_program_application_created` entry means that an organization applied to a verification program. The program is identified by `program_slug`, a string.

## 3. Group invitations by program

A `verification_program_role_invite_sent` entry means that someone received an email invitation to hold a role in the organization's verification program. Because it carries `program_slug` as well, you can place it beside the application for the same program. The `role` field reads `"accountable_officer"` or `"unspecified"`. Anthropic may add role values over time, so display an unfamiliar value instead of rejecting it.

## 4. List the linked accounts

A `verification_portal_account_linked` entry shows that an account was linked to the organization in the Verification Portal. Expect `account_id` in one of three forms: a user profile ID like "uprof_01HX...", a Google Cloud project number, or an AWS account ID. This activity has no `program_slug`, so it cannot be grouped by program.

## 5. Read every page

Results arrive in `data`, alongside `first_id`, `last_id` and `has_more`. Keep paging until `has_more` is `false`, even when a page is shorter than `limit`.